**Q: I'm adapting the S&P Global funding-digest skill for social apps. "Lemon8" resolves in S&P Global, so that's the ByteDance app and I can add it as a starter company, correct?**

That match is the wrong company. The skill's Sector Seed Companies Reference, in anthropics/financial-services, warns that the brand name "Lemon8" resolves in S&P Global to a small Dutch company, Lemon8 B.V., and not to the ByteDance social media app. It lists Lemon8 as excluded from the Consumer Social / Media seeds, with the instruction "Do not use." The reference adds a second reason: ByteDance's apps are subsidiaries and do not have independent funding rounds. The seeds it does give for that sub-sector are Discord, Reddit and Substack.